**Worked example: a fundraise with the Juniper Square plugin for Claude**

Consider a hypothetical general partner (GP), the manager of a private fund, who is raising a new offering and meeting limited partners (LPs), the fund's investors. The GP uses the Juniper Square plugin from the Claude marketplace (claude.com/marketplace/plugins/juniper-square). According to that listing, Juniper Square is "the operating system for the private markets", and the plugin lets users query and act on data that spans investor contacts, fund offerings, positions, subscriptions, documents and more. Three of its skills fit this scenario.

**After a conference.** The GP comes back with an attendee list. The contact-import skill reads it, compares each row with the contacts already in the Juniper Square CRM, and imports the people without creating duplicates. A CSV, spreadsheet, Preqin export or pasted table would also have worked as input.

**Setting up the offering.** The GP has a private placement memorandum (PPM) and a set of supporting files. The data-room-builder skill takes the deal terms from the PPM, or from a teaser, and lays out the folders of the offering's data room. Each of the GP's files is then uploaded with NDA (non-disclosure agreement), watermark and download settings. The same skill can add to a data room that already exists.

**Before a meeting.** One conference attendee agrees to talk. The investor-tearsheet skill prepares the GP with a one-page tearsheet that attributes its sources, combining Juniper Square data with the organization's public footprint. It is published as a Claude artifact, and the skill serves meetings with LPs as well as with prospects.